**I'm reviewing our handler for Claude's memory tool. Which commands should it reject outright?**

**Answer:** Code that carries out Claude API memory tool commands should refuse a command when any one of these conditions is true:

- The path doesn't start with `/memories`.
- The path contains `..` or a backslash, since either can lead out of the folder.
- The file's real location is outside the memory folder. A symbolic link inside the folder can point anywhere, so check where the path really ends up.
- The command would delete or rename the memory folder itself, along with every note in it.

Apply these checks to both paths of a `rename`. When you refuse, return the error to Claude in a `tool_result` with `is_error` set to true.